Who approves letting an auto-renewal lapse, and who approves a renegotiation above a dollar threshold, should be confirmed as current in the playbook's escalation matrix before a team turns on scheduled runs of Renewal Watcher, according to that template's README in anthropics/claude-for-legal. The matrix is what determines whether `escalation_needed: true` gets set and to whom the item is routed, and the worker that consults it is `deadline-calculator`. Formatting is handled separately, by the `escalation-flagger` skill that `alert-writer` loads.